**Claude won't overwrite a SharePoint document through the Microsoft 365 connector, but the document's label isn't one we blocked. Bug?**

That's expected under sensitivity label blocking (beta, Enterprise plans). The Microsoft 365 connector refuses to replace a file's content when Microsoft reports any label on the file, blocked or not, because replacing the content could remove the label.

Other file actions follow a narrower rule. They are restricted for files with a blocked Microsoft Purview label and for files whose label can't be determined, such as password-protected files. When Claude tries to open or download one of those, it gets a notice instead of the content. Renaming, moving, copying, or deleting such a file is refused.